**Connecting users to a remote MCP server (`build-mcp-server` skill)**

The `build-mcp-server` skill is the entry point of Anthropic's `mcp-server-dev` plugin, a set of skills for designing and building MCP servers that work with Claude. Its reference file `remote-http-scaffold.md` explains how people reach a remote streamable-HTTP server after it has been deployed: they add the server's URL directly, and there is no install step. The file then lists how this works in Claude Code and in Claude Desktop or Claude.ai, and it mentions the public connector directory.